Context awareness tags are supplied by the Claude API itself, with no setting to enable. For Claude Sonnet 4.5 and Claude Haiku 4.5, the API places the total context window in the system prompt of every request:

```xml
<budget:token_budget>200000</budget:token_budget>
```

Developers never send tags like this one themselves. Injection is limited to those two models, and no other model receives the tags.